**Breakout rooms, annotations and whiteboard exports on Windows**

Breakout rooms are called subsessions in the Zoom Video SDK, and among the Windows delegate methods covering them are the two shown below. Annotation events go to four `IZoomVideoSDKDelegate` methods: helper cleanup to `onAnnotationHelperCleanUp`, helper activation to `onAnnotationHelperActived`, privilege changes to `onAnnotationPrivilegeChange` and tool type changes to `onAnnotationToolTypeChanged`. A finished whiteboard export delivers its format, data and length to `onWhiteboardExported(ZoomVideoSDKExportFormat format, unsigned char* data, long length)`, and whiteboard share status reaches `onUserWhiteboardShareStatusChanged`.

```cpp
void onSubSessionStatusChanged(ZoomVideoSDKSubSessionStatus status,
                               IVideoSDKVector<ISubSessionKit*>* pSubSessionKitList) override {}
void onSubSessionManagerHandle(IZoomVideoSDKSubSessionManager* pManager) override {}
```